**`provider_config.gcp.project_number`**

`provider_config.gcp.project_number` identifies the Google Cloud project that holds the storage bucket for an `anthropic_beta_external_storage` resource in the Anthropic Terraform provider. The value is the project number, not the project ID, and it is an optional string. Like the rest of `provider_config`, it cannot be updated in place: changing it destroys and re-creates the resource.

```terraform
gcp = {
  project_number = "<project number>"
}
```